"A judgment, not a duty" is how the plan brief of the math-proof plugin's siege skill describes raising the goal, that is, adopting a more significant statement after the current one is proved. If nothing clearly more significant looks within reach, the judge sub-agent concludes on the proved goal. A raise also has a limit. When the first two waves (batches of worker queries) aimed at the raised goal bring no proof and no new route to one, the judge comes back to the already proved goal at the next plan step and concludes. The raising round's own wave counts as the first.